With a presentation an hour away, a sales engineer wants a quick run-through proving his freshly installed spreadsheet chat works from end to end. The setup checklist of the assistant-ui × Claude Managed Agents quickstart (anthropics/claude-quickstarts) ends with three checks.

First comes the "golden turn." Drag `sample_data/sales.csv` onto the composer, use *Summarize the attached spreadsheet*, and send. A file card should appear, followed by an Allow/Deny gate on the first `bash` command. Deny it once with a note to watch the agent adapt, then Allow the next.

Second, ask "Chart revenue by month." A `show_chart` card should render inline.

Third, reload the page mid-conversation to confirm persistence. The history, the gates already settled, and the sidebar title should all come back.